Is an agent confined to approved sites when its Claude Managed Agents (beta) cloud sandbox has open internet access? It is not. In the networking mode named `unrestricted`, sandbox code may address any internet host, with one exception: hosts that appear on a general safety blocklist. Because that list only removes certain hosts and does not define a permitted set, neither the agent's choice of other sites nor its behavior on those sites is constrained by it.